**Server up, sandboxes down**

A robotics lab's simulation agents run code in locked-down sandboxes, using images that staff copy onto each node in advance. After upgrading self-hosted Claude Managed Agents on Kubernetes from 0.16.0 to 0.20.0, the server responds but no sandbox starts.

Two causes apply to upgrades from 0.16.0 or earlier, and the lab could have both.

With `egress.mode` set to `closed` or `gateway`, sandboxes don't start if they can reach the internet over IPv6 or reach node-level DNS, such as NodeLocal DNSCache. The operator runs the startup checks and closes any open route.

With images preloaded on nodes, sandboxes don't start unless `image.pullPolicy` is `IfNotPresent`. The value goes in every sandbox values file, such as `cma-values.yaml`, so a lab with several of these files edits each one.